**Typing the `input` argument when a tool takes no fields**

Some actions of Claude's computer use tool carry no fields at all, yet a `BetaAbstractComputerToolset20260801` driver (beta) still annotates their `input` argument. There are four such tools: `screenshot`, `cursor_position`, `left_mouse_down` and `left_mouse_up`. Look for their types in the same place as the types for clicks and keys. TypeScript SDK users import from `@anthropic-ai/sdk/resources/beta`, and Python SDK users import from `anthropic.types.beta`.

```typescript
import type {
  BetaComputerLeftClickInput,
  BetaComputerScreenshotInput
} from "@anthropic-ai/sdk/resources/beta";
```